If a PowerPoint slide worker (one of the builders behind `delegate_slides`, under a Claude account sign-in) starts code execution, a tool search, a web fetch or a web search, the Claude for M365 add-in stops the worker once that reply arrives. The add-in also discards worker calls unrun when their reply includes a provider-run tool, hits its length limit, or comes after Stop, after the time limit or after the worker's last look at its slide. None of these calls, nor a web search run by the check behind Word's `explain_edits`, produces an `agent.tool_execution` span on a custom OpenTelemetry collector.